**Edits in nested folders slip past the check**

Daniel works in a monorepo where each package has its own source folder, such as `packages/api/src`. He set Claude Code to run a formatter after edits under `src`, yet it fires only for the top-level folder and skips every package.

The cause is the pattern in his hook's `if` condition, the permission rule that filters when a Claude Code hook handler runs. For a file tool, a `dir/**` pattern such as `"Edit(src/**)"` matches only the `src` directory in the working directory and the files beneath it. Matching a directory named `src` at any depth takes a leading `**/`:

```json
{
  "type": "command",
  "if": "Edit(**/src/**)",
  "command": "/path/to/format.sh"
}
```

With `"Edit(**/src/**)"`, the handler also runs when Claude edits files in Daniel's nested package folders.